**What does a host allowlist check look like for Claude's browser toolset? Any parsing details I'd miss?**

Anthropic's example URL policy for the beta browser toolset (Python and TypeScript SDKs) is a starting point, not a production policy. Its Python check:

```python
import re
from urllib.parse import urlsplit

ALLOWED_HOSTS = ("example.com", "iana.org")
SCHEME_PREFIX = re.compile(r"[a-z][a-z0-9+.-]*:", re.IGNORECASE)

def is_allowed(url: str) -> bool:
    if url.lower() == "about:blank":
        return True
    with_scheme = url if SCHEME_PREFIX.match(url) else f"https://{url}"
    try:
        parts = urlsplit(with_scheme.replace("\\", "/"))
    except ValueError:
        return False
    host = parts.hostname or ""
    listed = any(host == name or host.endswith(f".{name}") for name in ALLOWED_HOSTS)
    return parts.scheme in ("http", "https") and listed
```

It permits `about:blank`, supplies `https://` when a scheme is missing, and rejects anything unparseable. Backslashes become slashes before parsing because a browser treats `\` as `/` in a web URL. Only `http` and `https` pass, and the host must match a listed name exactly or end in `.` plus that name.